@Claude, according to the `config-guide` skill in the claude-tag-troubleshoot plugin, is configured through a small set of layered objects in the claude.ai admin settings. The objects are agents, agent scopes and identity profiles, plus the presets, connections, repos and instructions attached to them. The skill gives the effect in one sentence: "The layering decides what any given session can see and do."